An organization that wants to judge where its code modernization practices stand, and how to make them more effective, can compare itself against four levels of maturity. Organizations typically move through these in sequence, since every level rests on the one before it and so forms a pathway for evolving capabilities over time. The example version labels them Ad hoc, Planned, Systematic and Optimized. Anthropic presents this framework as the modernization maturity model in The Code Modernization Playbook.